**Q: I'm setting up a Managed Agents agent on Amazon Bedrock with Terraform. Is there a way to control where the web fetch tool gets the URLs it's allowed to open?**

Yes. In the Anthropic Terraform provider, the `anthropic_beta_bedrock_agent` resource represents a Managed Agents agent on Amazon Bedrock, and it has a setting for this at `tools.agent_toolset_20260401.configs.web_fetch.url_sources`. That block decides which sources contribute URLs that the `web_fetch` tool may fetch. It has three attributes, all optional: `client_tool_results` for the results of custom tools, `server_tool_results` for the results of the `web_search` and `web_fetch` tools, and `user_input` for the text of user messages. Leaving out `url_sources` altogether allows every source. The provider is in public beta, so breaking changes may require updates to your configuration.